"App Instance Communication" is an example in the zoom-apps-sdk skill of the Zoom plugin, which sits in the partner-built folder of Anthropic's knowledge-work-plugins GitHub repository. Its file is `partner-built/zoom-plugin/skills/zoom-apps-sdk/examples/app-communication.md`. It shows how to sync data between a Zoom App's main client instance and its meeting instance with two Zoom Apps SDK calls, `connect()` and `postMessage()`:

```javascript
await zoomSdk.connect();

await zoomSdk.postMessage({
  payload: JSON.stringify({ type: 'greeting', data: 'Hello from this instance!' })
});
```